**I've written status reports for years and like tables and subheadings. Can a 3P update use those?**

Not under the 3P updates guide in the internal-comms skill of Anthropic's anthropics/skills repository, which says, "Never use any formatting other than this." The one permitted layout for a Progress, Plans, Problems update is a header line followed by three labeled lines:

```
[pick an emoji] [Team Name] (Dates Covered, usually a week)
Progress: [1-3 sentences of content]
Plans: [1-3 sentences of content]
Problems: [1-3 sentences of content]
```

The emoji at the front is part of the format. The guide asks Claude to pick one that is fun and captures the vibe of the team and the update.